**Nothing arrives from Claude Code: where to look**

Hana, a tooling engineer at a publishing house, enabled OpenTelemetry export in Claude Code an hour ago, and her backend is still empty. She has been changing variables at random and restarting.

The Claude Code debug log is the better next step. She starts Claude Code with a path for the log, then reads the file written there:

```bash
claude --debug-file <path>
```

Two prefixes in that log are easy to confuse. Errors marked `[3P telemetry]` are the relevant ones: 3P stands for third-party, and Claude Code uses this label to report failures from the exporters that she configured. Lines that begin with `[Anthropic telemetry]` describe Anthropic's separate operational telemetry, and they don't indicate a problem with her setup.

Hana searches the file for `[3P telemetry]` and works from the errors she finds there.